**Using your own database key in place of the profile ID**

Your app probably has its own identifier for each customer, but that value isn't what Claude Platform linked billing, currently in beta, uses to name them. The Claude API expects a well-formed ID that matches a user profile in your organization. Anything malformed, or any ID outside your organization's set of profiles, is rejected with status 400 and type `invalid_request_error`, without an error code. Look up the customer's user profile ID and resend the request with it in the `anthropic-user-profile-id` header.